**Q: Unpaid overtime claim just landed on my desk. What elements would the claim-chart skill start me with, and where do exemptions fit?**

For an FLSA overtime claim, the element templates for the claim-chart skill in Anthropic's claude-for-legal repository give four baseline elements. First comes an employer-employee relationship covered by the FLSA, through either enterprise or individual coverage. Second, the employee worked more than 40 hours in a workweek. Third, the employer failed to pay time-and-a-half for the overtime hours. Fourth, the employee is non-exempt. The template notes that exemptions are affirmative defenses, and the file says elsewhere that the party raising a defense generally must prove its elements. Before mapping, confirm the list against the governing statute or the pattern jury instruction that applies.